**What a successful sign-out returns**

A `200` status with a user record in the body indicates that a member was signed out of Claude through the Claude API:

```json
{
  "id": "user_01WxYzAbCdEfGhJkMnPqRsTu",
  "added_at": "2024-10-30T23:58:27.427722Z",
  "email": "user@example.com",
  "name": "Jane Doe",
  "role": "admin",
  "type": "user"
}
```

This sample has six fields: `id`, `added_at`, `email`, `name`, `role` and `type`. It comes from the Sign Out User endpoint, `POST /v1/organizations/users/{user_id}/sign_out`, a beta for Claude Enterprise organizations, and the object type is called `BetaOrganizationUser`.